# Lab Exercise: Make a Silent Worker Stream Its Answer

**Aim.** Observe which subagent output Claude Managed Agents (beta) previews live. The lab assumes a multiagent session with a coordinator and one worker, each running in its own thread. A preview is a series of deltas, the text fragments delivered during generation.

**Setup.** List the session's threads with `GET /v1/sessions/{sid}/threads` and note the worker's `id`. Opt in to previews on that thread:

```
GET /v1/sessions/{sid}/threads/{tid}/stream?event_deltas%5B%5D=agent.message
```

The query string is the URL-encoded `event_deltas[]` parameter, the same one the session-level stream accepts. Give this connection an accumulator that collects its deltas, separate from any accumulator on another stream. End the read loop on `session.thread_status_idle`.

**Run 1.** Use this worker `system` prompt:

```
Compare the two files and report the differences to the coordinator.
```

If the worker does nothing except report back, the accumulator is empty when the loop ends. The URL and the thread are both right. The comparison left the thread as `agent.thread_message_sent`, with the text in `content` and the recipient in `to_session_thread_id` and `to_agent_name`, and that reply is never previewed.

**Run 2.** Change the order of work in the prompt:

```
Compare the two files. First write the differences as a plain
assistant message in your own thread. Only then report to the coordinator.
```

When the worker follows this prompt, the plain assistant message produces deltas and the accumulator fills. The report that follows still has no preview.

**Questions.**

1. *Which output qualifies for a preview?* Plain assistant text only.
2. *A second worker is added. How many accumulators does watching both require?* Two, one for each connection.
3. *What would change Run 1's result, a different parameter or a different prompt?* A different prompt, because the opt-in was already correct.